**How an MCP server asks for the client's directories mid-request**

Suppose a Model Context Protocol (MCP) server is partway through handling a client request and wants to know which filesystem locations the client has marked as relevant. Under protocol version `2026-07-28`, it responds with an `InputRequiredResult`, and the `inputRequests` of that result carries the following:

```json
{
  "method": "roots/list"
}
```

This is the `roots/list` request of the Roots feature, which is deprecated as of that same version and which new implementations SHOULD NOT adopt.